**Changing the watched files when the directory changes**

*In Claude Code, can I swap out which files get monitored each time Claude moves to another directory? And does what I return get added to the old list?*

You can swap them, but the new list replaces the old one instead of extending it. A CwdChanged hook, which runs when a shell command in the main conversation changes the working directory, may return `watchPaths` in its JSON output. That field is an array of absolute paths, and it becomes the dynamic list of files that the FileChanged event watches for changes on disk.

Files named in your FileChanged `matcher` configuration stay watched whatever you return. To drop all dynamic paths, which is typical on entering a new directory, return an empty array:

```json
{
  "watchPaths": []
}
```